**Q: I just started using Anthropic's small-business plugin for my books. Is there a list somewhere of the mistakes that tend to happen when closing out a month?**

Yes. The plugin's month-end-prep skill includes a gotchas reference file, `small-business/skills/month-end-prep/reference/gotchas.md`, in the GitHub repository anthropics/knowledge-work-plugins. It collects common mistakes and edge cases in month-end close. Each entry gives the pattern, the reason it matters, and a Bad / Good example. The entries cover flagging split transactions as duplicates, scanning bank lines for duplicates in a Xero ledger, treating a refund as a missing settlement, comparing a gross PayPal amount to a net QuickBooks deposit, and advancing past Step 6 of the skill with unresolved flags.